Tomás, a freelance photographer, wants Claude to stop needing him at the sign-in page of the three sites he uses most: a print lab, his bank, and a client portal that sends him through the client's single sign-on provider. He isn't sure where to begin.

The starting point for saved logins, the beta feature for Claude's browser tasks announced on Dec 18, 2026, is the sign-in itself. While Claude is working in its cloud browser and Tomás signs in to a site, he selects Save for next time. On later visits the browser can sign in to that site for him.

He should not expect this to cover all three sites. Anthropic's changelog says some logins can't be saved, including many banks and single sign-on providers. The bank and the client portal are the two he may still have to sign in to himself.